Students on Amara's online course platform can collapse a notes panel, and when they do, the embedded Zoom meeting should grow to use the freed space. She has been looking for a way to change the meeting's dimensions after it has loaded.

According to the Component View skill in the partner-built Zoom plugin for Claude (anthropics/knowledge-work-plugins), the container element's size determines the size of the meeting UI. Component View is the Zoom Meeting SDK for Web mode that renders the meeting inside an element the developer supplies through `zoomAppRoot`. Resizing dynamically therefore comes down to changing that element's `style.width` and `style.height`:

```javascript
// Just resize the container
document.getElementById('meetingSDKElement').style.width = '1200px';
document.getElementById('meetingSDKElement').style.height = '800px';
```

In this code, `meetingSDKElement` is the id of the container that was passed to `client.init()`. Amara can run these two lines from the handler that collapses her notes panel.